**Telling whether a Managed Agents session came from a deployment**

Some sessions in Claude Managed Agents (beta) are created from a deployment reference, and others are not. The session object records the difference in one field. A session of the first kind carries the deployment's ID as a string, while a session of the second kind has null. That field is `deployment_id`, and because it is marked optional in the response to `POST /v1/sessions`, client code should also handle its absence.